**`browser` is a reserved entry name**

`browser` cannot be the name of any other entry in the `tools` array when a Claude API request declares the browser use tool. A second limit applies to the toolset itself: a request holds only one `browser_toolset_20260801` entry. Names of individual members are not reserved in the same way. A custom tool, or a member of the computer use toolset, may be called `screenshot` just as the browser member is, because Claude's calls carry `toolset_name` to distinguish them.